Each month, Henrik reads through what colleagues at his engineering consultancy have typed into Claude and flags anything that breaks company policy. By the time he finds a problem, Claude has long since answered. He wants the decision made before any reply exists.

Inference hooks, generally available on Claude Enterprise plans, moves the check to that point. Once an Owner or Primary Owner turns it on, Claude sends every prompt to a server the consultancy hosts before it starts generating a response. The server compares the prompt with the firm's policy and answers allow or deny, and Claude waits for that answer before it continues. If the server is unreachable, returns an error, or is too slow, the "Failure handling" setting takes over, and its default lets the request proceed without a check.